Code carried over from an older Claude model still hands out a fixed reasoning allowance on every call in a wedding seating-chart planner. The number was tuned by hand, and it serves a 30-guest dinner and a 400-guest reception identically. The app now runs on Claude Opus 4.6.

That fixed allowance is extended thinking, the manual `budget_tokens` mode of earlier models, and it is deprecated on Claude Opus 4.6. The mode to use instead is adaptive thinking, in which the model itself decides how much to think. With it, the developer no longer has to pick one token count for both small and large events.

Control does not vanish. The effort parameter steers adaptive thinking, and its default for Claude Opus 4.6 on the Claude API is `high`. The developer should move off `budget_tokens` and adjust effort instead.